The `Circular $ref detected` error has two fixes on the Claude API. It occurs when a custom tool with a reference cycle in its `input_schema` is enabled for programmatic tool calling, in which Claude's code calls tools through the code execution tool (`code_execution_20260120` or later). The first fix leaves the tool direct-only: omit `allowed_callers`, or set it as shown below. The second fix removes the cycle from the schema. With the first, other tools in that request remain callable from code.

```json
{ "allowed_callers": ["direct"] }
```